**How do I loop over chunks in Python when the document is too big to send whole?**

*I've got `add_context(text_chunk, source_text)` working. It asks Claude to situate a chunk and returns the context plus the chunk. How do I feed it partial context for every chunk?*

Build the context for each chunk from the opening chunks and the ones just before it, as in this contextual retrieval loop:

```python
for i, chunk in enumerate(chunks):
    context_parts = []
    context_parts.extend(chunks[:min(num_start_chunks, len(chunks))])

    start_idx = max(0, i - num_prev_chunks)
    context_parts.extend(chunks[start_idx:i])

    context = "\n".join(context_parts)

    contextualized_chunk = add_context(chunk, context)
    retriever.add_document({"content": contextualized_chunk})
```

`num_start_chunks` sets how many chunks come from the start, and `num_prev_chunks` sets how many preceding chunks are added. The joined string is passed to `add_context` in place of the full document, and each contextualized chunk is stored with `retriever.add_document`.